How many Claude tokens did an edit add to or remove from a file? The answer comes from counting the old text, counting the new text in a separate request, and subtracting one `input_tokens` value from the other. The subtraction happens in the developer's own code, because `POST /v1/messages/count_tokens`, the Claude API's token counting endpoint, is stateless.